On Amazon Bedrock, the tool field `eager_input_streaming` is supported for all Claude models. Set to `true` on a tool definition, it turns off the buffering of that tool's input so that fragments stream as they are generated. One exception has been observed: older Bedrock deployments of Opus 4.5 / 4.6, Sonnet 4.0 / 4.5 and Haiku 4.5 have returned a 400 on the field. If one of those deployments does so, drop `eager_input_streaming` from the tools in requests sent to it.